# Decision Guide: Shaping a Hookify Rule

After the hookify plugin's `/hookify` command has found unwanted behaviors, it has Claude put three questions to the user through the AskUserQuestion tool. The answers determine what each rule file contains.

**Which behaviors deserve a rule?** The first question, headed "Create Rules", is a multi-select with at most 4 options, so several behaviors can be chosen at once.

**Warn or block?** The second question is asked for each selected behavior, and it sets the rule's `action`.

- "Just warn" gives `action: warn`. The message appears and the operation is allowed. This is the default.
- "Block operation" gives `action: block`. The operation is prevented or the session is stopped.

**Which patterns trigger it?** The third question shows the detected patterns, and the user can refine them or add more.

**One pattern or several conditions?** When one regex describes the behavior, the simple format is enough. `event` is one of five values, and the body is the message Claude sees when the rule triggers:

```markdown
---
name: {rule-name}
enabled: true
event: {bash|file|stop|prompt|all}
pattern: {regex pattern}
action: {warn|block}
---

{Message to show Claude when rule triggers}
```

A more complex rule replaces the single `pattern` with a `conditions` list, in which each entry has a `field`, an `operator` and a `pattern`. The command's template, which uses `event: file`, pairs a check on the file path with a check on the new text:

```yaml
conditions:
  - field: file_path
    operator: regex_match
    pattern: \.env$
  - field: new_text
    operator: contains
    pattern: API_KEY
```